A successful upload to the Claude Enterprise Plugins API does not by itself prove that members are receiving the new plugin version, because a version can be stored without being served. To confirm, keep the `id` returned by `POST /v1/organizations/plugins/{plugin_id}/versions`, then fetch the plugin with `GET /v1/organizations/plugins/{plugin_id}`. The uploaded version is the served one when that `id` matches the plugin's `served_version_id`.